**Protecting an MCP server from repeated bad answers**

Rate limiting and throttling are standard techniques a server implementor can apply when a hostile client keeps answering input requests incorrectly so that the server asks for the same information over and over. The resulting load resembles what attackers could already cause with malformed requests, so the workflow did not introduce the risk. The channel for this attack is the `inputResponses` object defined by SEP-2322, the Model Context Protocol's Multi Round-Trip Requests proposal, created 2026-02-03 and kept unchanged since reaching Final status.